`break events` is the statement that ends the read loop in the Go streaming pattern for Claude Managed Agents (Anthropic Go SDK, beta namespace). It refers to the label `events:` written just before `for stream.Next()`, and it is issued from inside the type switch. The pattern uses it twice: on a terminated event, and on an idle event whose stop reason is not `requires_action`.

```go
events:
for stream.Next() {
    current := stream.Current()
    switch event := current.AsAny().(type) {
    case anthropic.BetaManagedAgentsSessionStatusIdleEvent:
        if event.StopReason.Type != "requires_action" {
            break events
        }
    case anthropic.BetaManagedAgentsSessionStatusTerminatedEvent:
        break events
    }
}
```